**Q: I administer Claude Code for my company. Do I need a whole new set of controls to manage mods?**

Your existing plugin controls already cover them. Mods, the TypeScript functions that change how Claude Code works, ship inside plugins, so the controls for plugins apply to mods as well. Admins can allow or block plugin marketplaces, and where that is configured depends on the plan. On Team and Enterprise plans, an owner sets it in the admin console. On Claude API and third-party API plans, admins push managed settings to users' machines.